**Is there a separate KMS key for transcripts in an EFS bucket, so `kms:Decrypt` alone limits what staff see?**

There isn't. A single key encrypts everything in an Enterprise Frontier Safeguards (EFS) Amazon S3 bucket, retained data included, so S3 permissions have to do the limiting. In readers' own IAM policies, grant `kms:Decrypt` on the key, `s3:GetObject` under `transcripts/` and the review folders, and `s3:ListBucket` restricted to those folders by an `s3:prefix` condition. Give no S3 grant on any other folder.

People who write responses additionally need `s3:PutObject` on `review-responses/*` and `kms:GenerateDataKey` on the key. Have them use the bucket's default encryption, since Anthropic can't read a response under a different KMS key.